**Renewed, skipped, or blocked on setup: MCP tunnel renewal outcomes**

Reading the log tells you how a server certificate renewal ended on a Claude Enterprise MCP tunnel where the setup component is the issuer. If setup must run before a retry, you'll see `run init first` or `setup did not finish the change to a new CA`, where CA means certificate authority. If nothing was done because over 30 days of validity are left, the line is `not yet due for renewal; skipping`. A renewal that went through ends up logged as `certificate renewal completed successfully`.